**What happens when a subagent's context grows large**

A Claude Code subagent that reads many files or long logs accumulates tokens in its own separate context window. As that context nears the threshold called the auto-compact window, Claude Code compacts it automatically. The measurement is the subagent's own context. If you wonder whether an environment-level override of compaction reaches these delegated workers, it does: subagents are covered by `CLAUDE_AUTOCOMPACT_PCT_OVERRIDE`.